Two engineers on a veterinary appointment assistant disagree. One ran a request at a higher setting and saw Claude think less than at the setting below it; the other reran the test and got the opposite. Each believes the other made a mistake.

Both results can be real. The setting is effort, which determines how many tokens Claude spends on a response, and token use at a given level varies between runs. Anthropic's example sweep on Claude Opus 5.5 showed the same inversion: one run at `high` used less thinking than any run at `medium`. Over three runs, thinking tokens spanned 19–116 at `high` and 77–97 at `medium`.

To settle the argument, the engineers gather many real appointment requests, send each at every level their model supports through `output_config={"effort": ...}` in the Claude Messages API, and compare average output and thinking tokens per level.